A travel planner app writes five-day itineraries with the Claude API. Users stare at a spinner until the whole plan is ready, and the developer has added rotating "fun facts" to distract them.

Streaming addresses that wait directly. It lets Claude start sending back its response before the full output is complete. Users see the output in real time, which can significantly improve the application's perceived responsiveness: a traveler can read the first day while the later days are still being generated.

With streaming enabled, the app processes output as it arrives. It can update the user interface with each new piece of text, or perform other tasks in parallel. To measure the pause that remains, the developer can track time to first token (TTFT), the time from sending the prompt until the model generates the first token of the response.